**Lazy refresh and stale-on-failure in Claude's discovery cache**

Lazy refresh describes how Claude updates its cached copy of an MCP server's OAuth discovery metadata. After the staleness window (about five minutes by default) has elapsed, the first authorization that successfully re-runs discovery picks up the new value, and it then propagates to everyone. Stale-on-failure covers the error case: when a refresh fails, Claude serves the stale entry and tries again on a later request. An unreachable discovery endpoint therefore delays the change without immediately breaking existing connections.